**Resumed a transcript export the next day and the cursor had expired**

My job paused partway through `GET /v1/compliance/apps/sessions/local/{session_id}/messages` on the Claude Compliance API. I thought saved cursors lasted indefinitely. Can I resume?

**Answer:** You have to start over. Cursors on the local session messages endpoint expire 24 hours after the walk began, where a walk is one pass through the pages. The clock runs from the start of the walk, not from your latest page. After that you get a 400 `invalid_request_error`:

```text
The page cursor has expired. Restart the walk without a page parameter; results will reflect the current retention boundary.
```

Send the request again with no `page` parameter. The new walk applies the retention boundary in effect when it starts, so messages that aged out of the retention period meanwhile are no longer returned.